**Q: The same review comment has come back on every round of our Claude app's eval tuning, even after we "fixed" it. What's that telling us?**

A: In a `/claude-api hillclimb` loop, a review finding that recurs across rounds is a sign of a structural problem in the artifact you're tuning, meaning how the content is organized. A related sign is one dimension, such as a language or a provider, that underperforms no matter which feature a round targets. A third is content that exists but isn't reached. The response is to reorganize. Merge facts that are duplicated in several places into one table, split a monolith file, or fix the routing that leads to the content. Adding more of the unreached content doesn't address this kind of failure.